**Relative plugin paths in a Claude Code marketplace**

Relative paths resolve from the marketplace root, the directory holding `.claude-plugin/`. These two values fail:

```json
{ "source": "plugins/my-plugin" }
{ "source": "../shared/my-plugin" }
```

The first omits the leading `./`; only `"."` and a bare name under `metadata.pluginRoot` are exempt. The second climbs out of the root with `..`. `claude plugin validate` marks both as Errors. Since Claude Code v2.1.285 the missing prefix prints `Invalid string: must start with "./"`. Earlier versions printed `Invalid input`, the Error for a `source` matching no known type. A local path that is or crosses a symlink goes unread and earns a Warning.